Reading values off dense charts is a task where, Anthropic reported, the highest effort setting of Claude Opus 5 was less accurate than the lowest effort setting of Claude Opus 5.5. Accurate reading extends to dense documents, screenshots, and diagrams, according to the company. In its November 12, 2026 article on knowledge work, Anthropic called Opus 5.5 its best Opus model for vision.